Yuki wrote a regular expression to hide a token in a config file from Claude Code's sandboxed commands on Linux. She worries that a tool update could rename the field, so that her pattern matches nothing.

The `onExtractNoMatch` field of a `mask` entry in `sandbox.credentials.files` decides what follows when `extract` or `decode` finds nothing to mask. Its default, `"warn"`, leaves the real file readable inside the sandbox, which is the outcome she fears. `"deny"` makes the file unreadable and is the value to set when a pattern might miss. `"error"` stops sandbox setup until the configuration is fixed.

```json
"onExtractNoMatch": "deny"
```

Claude Code treats `deny` as `error` when the read block wouldn't be enforced. That happens if filesystem isolation is disabled or if a `sandbox.filesystem.allowRead` entry re-opens the path.